"Re-derive, do not patch" is a rule in the `quote-build` skill of Anthropic's Claude for Manufacturing plugin. When a parameter of a quote changes, Claude is told to re-run the affected lines of the cost buildup rather than adjust the total, and then to show the diff against the prior revision. The skill warns that patching a total by hand produces a quote whose cost-basis sheet no longer reconciles with its own front page, the very document the estimator was going to defend to their manager.